External access to a Kubernetes application in production calls for a LoadBalancer Service; outside production, a NodePort Service covers the same need. When communication stays internal, ClusterIP is the type to use. Routing HTTP or HTTPS requests by path or by host, terminating TLS and balancing load are jobs for Ingress. These networking rules come from the Kubernetes Operations skill, an example written for the enterprise-devops sample plugin in the plugin-dev plugin of anthropics/claude-plugins-official.